Elena's revised filtering script sits in a fresh folder, reviewed and tested, but agent traffic still follows the old rules. Several long jobs are running, and she wants to switch without disturbing them.

The script is a request hook, the `request` executable of Claude Code's self-hosted Agent Proxy, and the proxy looks for it only once, at start. To activate it, point `SELF_HOSTED_AGENT_PROXY_HOOKS_DIR` at the new folder and restart the proxy. On a VM that variable is in the proxy's systemd service file. In Kubernetes, point the pod's mount at the new ConfigMap, roll out the changed pod spec, and wait for the rollout. Elena should keep the downtime short: if the proxy stays down longer than a runner's lease, the runner can exit and interrupt its sessions.